**Briefing for operations engineers: the self-hosted side of Claude Managed Agents**

Most application developers see Claude Managed Agents as four cooperating resources: agents, sessions, environments and vaults. Those four form the product's high-level architecture, which is documented on platform.claude.com under `https://platform.claude.com/docs/en/managed-agents/`. An operations team that runs self-hosted sandboxes deals with an additional set of names, and this briefing groups them by where they show up.

In code, the names to recognize are `EnvironmentWorker.run` and `handle_item`, the poller `environments.work.poller` together with `drain`, and `beta_agent_toolset`. When one of these appears in a pull request, the change concerns the self-hosted sandbox.

At the terminal, the `ant` CLI supplies two worker commands:

```
ant beta:worker poll
ant beta:worker run
```

Both include the `beta:` prefix, which is part of the command and has to be typed as shown.

Webhook-driven wake is also part of self-hosted sandboxes. A team that already operates webhook infrastructure should review it alongside the poller and the CLI commands when deciding how to run its workers.

Memory stores add three more names in a self-hosted sandbox. One is `ANTHROPIC_WORK_SECRET`. The other two are settings, `memory_sync_interval` and `memory_sync_deletions`. Ask the application team early whether its agents will use memory stores. If they will, all three names belong in the deployment plan next to the worker setup.